**Paginating with `limit` and `page`**

`limit` and `page` are the two query parameters that paginate `GET /v1/compliance/organizations`, the List organizations endpoint of the Compliance API in the Claude API. `limit` caps the number of results, and `page` selects the next batch. The value for `page` comes from the previous response: copy its `next_page` token and send it on the following request.

```
GET /v1/compliance/organizations?limit=100
GET /v1/compliance/organizations?limit=100&page=<next_page token from the first response>
```

Every response also includes `has_more`, which says whether further records exist.